**Since Claude's citation quotes the PDF, PyMuPDF will always find that text on the cited page, right?**

Don't count on it. The Claude API gives you page numbers and `cited_text` for a PDF citation, but the matching is done separately by PyMuPDF, and `page.search_for` may come back with nothing for a given page. The Claude Cookbook's Citations notebook tests the result in Python and prints a message for the miss:

```python
text_instances = page.search_for(text_to_find.strip())
if text_instances:
    print(f"Found cited text on page {page_num + 1}")
else:
    print(f"{text_to_find} not found on page {page_num + 1}")
```

Here `text_to_find` is the cleaned `cited_text`, and `page_num` is the 0-based page index, so adding 1 gives the human-readable number. The notebook's highlighting code runs only inside the `if` branch.